Back-to-back `system` messages in a Claude Messages API request are validated as one unit. On the select models that support mid-conversation system messages, a single member holding `text`, `tool_addition`, or `tool_removal` blocks brings the whole run under the strict placement rules. The run must then directly follow a `user` turn or an `assistant` turn ending in a server tool result, must precede an `assistant` turn or close `messages`, and must not fall between a `tool_use` block and its `tool_result`. Otherwise the API returns a 400 error.